**Plugin-provided MCP servers in Claude Code**

A plugin-provided MCP server is a Model Context Protocol server bundled inside a Claude Code plugin. The plugin defines it under an `mcpServers` key, in one of two places: `.mcp.json` at the plugin root, or inline in `plugin.json`. Enabling the plugin makes Claude Code start the servers automatically, and their tools are offered next to those of manually configured MCP servers. The inline form looks like this:

```json
{
  "name": "my-plugin",
  "mcpServers": {
    "plugin-api": {
      "command": "${CLAUDE_PLUGIN_ROOT}/servers/api-server",
      "args": ["--port", "8080"]
    }
  }
}
```